Re-enabling Anthropic's Compliance API does not fill in transcript content for the hours or days when the API was disabled. No capture took place during that stretch, so the content is gone permanently, and collection begins again only at the point of re-enabling. This forward-only restart is how local session transcript capture works, and it applies to Claude Enterprise organizations.